`github.com/modelcontextprotocol/go-sdk` is the MCP SDK to add in Go when wrapping a Model Context Protocol (MCP) server as Claude Managed Agents (beta) custom tools, and `@modelcontextprotocol/sdk` is its TypeScript counterpart.

```bash
go get github.com/modelcontextprotocol/go-sdk
npm install @modelcontextprotocol/sdk
```

To send credentials to the MCP server, configure what you hand to the MCP transport: `HTTPClient` in Go and `requestInit` in TypeScript. Python code does the equivalent with the `http_client` it gives the transport.